Months ago, a platform engineer named Viktor set an environment variable so that his team's coding sessions wouldn't describe themselves to the model provider:

```
CLAUDE_CODE_AUTO_MODE_SERVER=0
```

That arrangement has an end date. In Claude Desktop on 3P with Google Cloud's Agent Platform, Auto mode uses a safety check that reviews Claude's actions, and each request that asks the provider for the review carries session details such as folder paths and a user name. After Claude Code's built-in safety check ends on February 16, 2027, at 10 AM Pacific Time (18:00 UTC), sessions ask the provider for the review even if `CLAUDE_CODE_AUTO_MODE_SERVER` is `0`.

Because Viktor relies on the variable to stop Code sessions from sending those details, he should turn off **Allow Auto mode** (`autoModeEnabled`) before the built-in check ends.